Only one kind of actor is listed for Academy Enrollments in the Claude API, where an enrollment is one member's record in one Claude Academy course. That kind is the user actor, written `AcademyEnrollmentUserActor`. Whereas the status type, `AcademyEnrollmentStatus`, offers four variants, the actor type has just this one. The type defined as `AcademyEnrollmentUserActor` is called `AcademyEnrollmentActor`.